**Missing tabs in the MCP Inspector**

A developer who opens version 2 of the MCP Inspector, the Python SDK's browser tool for testing Model Context Protocol (MCP) servers, may see no tabs for browsing the server at first. They stay absent until a connection exists. After the switch on the server's card is turned on and the status reads "Connected", three tabs become visible: Tools, Prompts, and Resources.